**Q: Hi! I name my terminal tabs carefully, and Claude Code keeps retitling them based on whatever we're talking about. Can I make it stop, and does that affect anything else?**

Set `CLAUDE_CODE_DISABLE_TERMINAL_TITLE` to `1`. That disables the automatic terminal title updates that Claude Code bases on conversation context.

```bash
export CLAUDE_CODE_DISABLE_TERMINAL_TITLE=1
claude
```

The variable has two other effects. Claude Code skips the background small/fast-model request that generates a session title, and it turns off status reports to your terminal. To keep the variable set across sessions on macOS, Linux or WSL, add the `export` line to `~/.bashrc`, `~/.zshrc` or your shell's profile file.